**Questions and answers: where the 1M token context window applies**

All answers concern paid Claude plans (Pro, Max, Ultra, Team, Enterprise). "Context window" means the number of tokens a model can take in during a conversation.

*Which models have 1M tokens in chat, Claude Code and Claude Cowork alike?*
Six do: Claude Fable 5.2, Claude Fable 5.1, Claude Opus 5.5, Claude Opus 5, Claude Sonnet 5.5 and Claude Sonnet 5. One caveat applies in Cowork, where Claude Sonnet 5 automatically compacts the conversation at 500K tokens.

*Where does Claude Haiku 5.5 have 1M tokens?*
It has 1M tokens when you chat with Claude and in Claude Code. In Claude Cowork its window is 500K.

*Are there models with 1M tokens in Claude Code and Cowork but not in chat?*
Yes, three: Claude Fable 5, Claude Opus 4.8 and Claude Opus 4.7. Each has 1M tokens in Claude Code and in Claude Cowork, and 500K in chat.

*What do I get in chat with some other model?*
The larger chat windows belong to Claude Fable 5.2, 5.1 and 5, Claude Opus 5.5, 5, 4.8, 4.7 and 4.6, Claude Sonnet 5.5, 5 and 4.6, and Claude Haiku 5.5. Any model outside that group has a 200K context window in chat.

*How much text is 200K tokens?*
With that window Claude can ingest 200K+ tokens, or about 500 pages of text or more.